A busy operations director at a logistics company opens the weekly summary of rule changes, sees most items marked low priority, and asks whether her team can skip those and act only on the flagged ones.

The README for Reg Monitor, the regulatory-feed agent template in Anthropic's claude-for-legal repository, warns against reading the labels that way: "Digest items are screened leads, not legal conclusions." The materiality filter applies a configurable threshold, not legal judgment. A change the agent classifies as "informational" may still be material to her business, and a change it flags as "material" may turn out not to apply.

The instruction is to review every digest. A licensed attorney decides whether an item requires action, disclosure, policy change or escalation, so the director should route the whole digest to counsel, including the low-priority entries.